**`message_start` and `message_stop`**

`message_start` and `message_stop` are two of the event types in a streaming response from the Claude Messages API. The `message_start` event (`RawMessageStartEvent`) has a `message` field whose value is a Message object, and this is the only place where that Message's `stop_reason` is null. The `message_stop` event (`RawMessageStopEvent`) carries no payload. Its single field is `type`:

```json
{"type": "message_stop"}
```